**Sizing note: how much room a compaction summary needs**

Space can run out in two places during on-demand compaction, the Claude API beta (`compact-2026-09-04`) that condenses already-sent messages into a signed `compaction` block. The summary may exceed the output allowance, or the input may leave no room for the summarization prompt.

**Output allowance.** Set `max_tokens` on the compaction request for the summary, not for a normal reply:

| Compaction request | `max_tokens` |
|---|---|
| Baseline | 16,000 or more |
| Streamed, `xhigh` effort | 64,000 |
| Streamed, `max` effort | The model's output limit |

A chat product that caps replies at a small value and copies that cap into the compaction request risks a summary that gets cut off.

**What a shortfall looks like.** Neither shortage raises an HTTP error. The response is a 200 whose `content` is empty and holds no block, and `stop_reason` reports how the summarization call ended. A value of `max_tokens` says that the summary was truncated, which points to resending with more room. A value of `model_context_window_exceeded` says that the summarization prompt did not fit, which points to resending with fewer messages.

"Fewer messages" still has to mean exactly the `messages` of a request that was already sent, so the harness picks an earlier, shorter request as its base.

**Outcomes that are not about size.** `end_turn` means the call produced no text, and `refusal` and `tool_use` can also appear on a response without a block.

A retry is optional in all of these cases. The conversation can carry on with no summary.